**What a payroll system must supply for anomaly checks**

Checking a pay run for anomalies requires knowing which hours originated on a timesheet, and one supported system marks this on its records. That system also provides each employee's pay type, rate, pay frequency, employment status and PTO policy balances, plus the pay schedule and the most recent completed run broken down by employee into gross pay, hours and tax lines. Anthropic's payroll-prep skill (small-business plugin) ranks it as first-class rather than as a backup: it is QuickBooks Payroll.